An observability platform, in the production-ready agent stack of Anthropic's article "Don't let infrastructure slow down your agent build," is the component that keeps every transcript of the agent's runs. Each transcript is recorded with the versions that produced it. The platform lets experts read the transcripts and say what went wrong, and it can be used during evaluations or in production.